One shared set of core agentic building blocks underlies the agents that Anthropic's internal teams build, whether the job is working over a long time horizon, managing an in-depth knowledge base or handling a task specific to one business function. Groups as different as People Operations and Engineering build these agents with Claude, as Anthropic reports in its Enterprise AI Transformation Guide.